**`command_lifecycle` frames**

`command_lifecycle` frames were added to stream-json and SDK sessions in version 0.3.206 of the Claude Agent SDK for TypeScript. They report the state of each uuid-stamped message, and the states in that release were `queued`, `started`, `completed`, `cancelled` and `discarded`. The same version stopped zero-API results from reporting a stale `duration_api_ms`. Version 0.3.238 later added the state `refused`, for a cross-session peer message declined by the session's receive-side policy.